Two caveats face a team that wants to limit its AWS organization policy exception to `sts:AssumeRole` and `sts:SetSourceIdentity` from Anthropic's broker roles, for an Amazon S3 bucket under Enterprise Frontier Safeguards (in beta). First, although those calls ought to suffice, every passing test that Anthropic has seen used the account-wide exception. Second, an exception that omits roles starting with `anthropic-review-broker-` can go unnoticed, because the `review` role is never tried by **Test setup** in the Claude Console.